**Schema check: for a stateful Zoom Team Chat bot, the Zoom plugin's suggestion is separate tables for installations, users and workflows, correct?**

Correct. The database integration example in the team-chat skill of the Zoom plugin (partner-built, in the GitHub repository anthropics/knowledge-work-plugins) suggests three tables for a stateful bot, that is, a bot that stores state in a database:

- The `installations` table has the columns `account_id`, `bot_jid` and `created_at`.
- The `users` table has the columns `zoom_jid` and `internal_user_id`.
- The `workflows` table has the columns `workflow_id`, `status` and `payload_json`.

The `users` table pairs a Zoom identifier with an internal one, which matches one of the example's reasons for storing state: linking Zoom users to internal system users. The example presents these as suggested tables.